**Starting numbers for a hand-rolled browser loop**

*Which model, token limit and loop bound does Anthropic's browser example without the tool runner use? I'd guessed `while True`.*

The loop is bounded. That example, for the beta browser toolset in the Python and TypeScript SDKs, sets `MAX_TURNS = 10`, and every request uses `claude-opus-5-6` with `max_tokens` of 1024.

```python
MAX_TURNS = 10

for _ in range(MAX_TURNS):
    response = client.beta.messages.create(
        model="claude-opus-5-6",
        max_tokens=1024,
        tools=[browser],
        messages=messages,
    )
```

Here `browser` is your driver object. TypeScript writes the same bound as `for (let turn = 0; turn < MAX_TURNS; turn++)`. Each pass sends one request, so the loop makes at most 10. It exits sooner when a response contains no calls for the browser toolset.